# How to Install the Claude Skills Cookbook and Open the First Notebook

These steps set up the Claude Skills Cookbook, Anthropic's notebook-based guide to Skills, which are packages of instructions, executable code and resources that give Claude specialized capabilities for specific tasks.

**Before you begin,** have three things ready: Python 3.8 or higher, an Anthropic API key (available at console.anthropic.com), and either Jupyter Notebook or JupyterLab.

**Step 1. Clone the repository** and move into the cookbook's folder.

```bash
git clone https://github.com/anthropics/claude-cookbooks.git
cd claude-cookbooks/skills
```

**Step 2. Create a virtual environment.** The cookbook marks this step as recommended. On Windows the activation command is `venv\Scripts\activate`.

```bash
python -m venv venv
source venv/bin/activate  # On Windows: venv\Scripts\activate
```

**Step 3. Install the dependencies.**

```bash
pip install -r requirements.txt
```

**Step 4. Configure the API key.** Copy the template, then edit `.env` and add your `ANTHROPIC_API_KEY`.

```bash
cp .env.example .env
```

**Step 5. Launch Jupyter.**

```bash
jupyter notebook
```

**Step 6. Open `notebooks/01_skills_introduction.ipynb`.** This is Notebook 1, "Introduction to Skills," and the cookbook tells readers to start there. It teaches the fundamentals of the Skills feature through quick-start examples. You begin with the architecture of Skills, then set up the API with beta headers. The remaining topics produce files: creating a first Excel spreadsheet, generating PowerPoint presentations and exporting to PDF format.